**My EKS pod already calls AWS APIs through its IAM role. Does adding Claude API federation replace that token?**

It adds a second token, and each one has its own job. The first is the IRSA (IAM roles for service accounts) token. The EKS pod identity webhook sees the `eks.amazonaws.com/role-arn` annotation, projects this token automatically, and exposes its path as `AWS_WEB_IDENTITY_TOKEN_FILE`. It carries `aud: sts.amazonaws.com` and is for AWS role assumption and AWS API calls, not for the Anthropic exchange.

For Workload Identity Federation to the Claude API, you project another token yourself and mount it at a dedicated path:

```yaml
volumes:
  - name: anthropic-token
    projected:
      sources:
        - serviceAccountToken:
            audience: https://api.anthropic.com
            expirationSeconds: 600
            path: token
```

The Anthropic SDK gets its identity token from this second file.